**Q: Members keep asking for a connector from the directory. How do I approve it from the command line, and what JSON body do I send?**

You send no body. Approve the Connector Request with an empty POST, authenticated by an Admin API key that has the `write:connector_requests` scope:

```bash
curl https://api.anthropic.com/v1/organizations/connector_requests/$DIRECTORY_CONNECTOR_ID/approve \
    -X POST \
    -H 'Content-Length: 0' \
    -H 'anthropic-version: 2026-10-21' \
    -H 'anthropic-beta: ce-connectors-2026-09-16' \
    -H "Authorization: Bearer $ANTHROPIC_API_KEY"
```

`$DIRECTORY_CONNECTOR_ID` is the ID of the connector's directory listing, prefixed `mcpd_`. The call enables the connector for the organization and approves every member waiting on it. Leaving out the beta header returns `404`, as if the endpoint did not exist. The Connectors API is in beta and available to Claude Enterprise organizations only, not to Claude Console organizations or organizations with HIPAA readiness enabled.